A land-surveying firm on Google Cloud uses a field-notes cleanup tool built on Claude and owns the bucket where its safety data lands. Its cloud administrator sends the tool's developer two questions: where in the bucket the test output should show up, and where a reply goes if a safety item needs one.

One location answers both. With a customer-held Google Cloud Storage bucket under Enterprise Frontier Safeguards (EFS) on Claude Platform, the place is the customer's own folders.

During verification, the developer sends test requests with the firm's user profile ID through the linked workspace, and the firm looks in its own folders for new objects, which can take time to appear. Later, if a Safety Case arrives, the firm answers with a response file in those folders. Anthropic doesn't notify the firm of a case and the developer can't respond for it, so the administrator also sets up alerts for new files.